A coding bootcamp onboards new teaching assistants each term. Its developer writes a script to invite them to the school's Claude Console organization and to set up a non-human identity for the grading pipeline. She planned to use the stored `sk-ant-admin01-` secret that already runs the cost reports.

That secret is a Console Admin API key, and these jobs call for the other admin credential: a token with the `org:admin` scope, which is short-lived and acts as a person or a service account. Only such a token manages service accounts and federation. By default, only a token can perform sensitive actions, and inviting members is one of them.

To run the script herself, she signs in with the `ant` CLI and the `org:admin` scope, which needs the admin role. To run it unattended on a platform with an identity provider, she uses Workload Identity Federation.